Running the same Claude app configuration through an eval several times shows how far its results drift with no change applied. A team searching for lower cost at equal or better quality needs that figure before its first round of candidates, because it decides which differences count as real. The team repeats the untouched baseline, turns the spread into a stated numeric threshold, and believes only deltas large enough to clear it. That threshold is called the noise bar.